A publisher who wants help from Claude with a newsletter, podcast or community on beehiiv may need to write and revise posts, look after subscribers and the segments they are grouped into, or set up automations. The same publisher may also schedule podcast episodes, moderate a community and read analytics. All of these jobs are named in the description of one listing in the Claude plugin marketplace, the plugin called Beehiiv.